"No customer typed this, so whose message is it?" A developer at a windshield replacement company has just created an appointment that Claude asked for, and he is holding a Python dict with the confirmation.

On the Claude Messages API, tool output goes back under `"role": "user"`. The message's `content` is an array, and the array holds a `tool_result` block, the block type that reports what a tool returned. The dict can be serialized with `json.dumps(result)` and supplied as that block's own `content`. Its `tool_use_id` must equal the `id` of the `tool_use` block in which Claude requested the call.

```python
import json

result = {"event_id": "evt_123", "status": "created"}

result_message = {
    "role": "user",
    "content": [
        {
            "type": "tool_result",
            "tool_use_id": tool_use.id,
            "content": json.dumps(result),
        }
    ],
}
```

This message comes last in the follow-up request, after Claude's earlier response.